**My prompt has a slot for a customer message. Do I have to type sample messages by hand before I can try it in the Anthropic Console?**

No, typing them is optional. The Anthropic Console's test case generation feature, announced on July 9, 2024, has Claude generate the input variables for a prompt, meaning the values that fill slots like yours. An inbound customer support message is the example Anthropic gives. Once the input exists, you run the prompt and see Claude's response to it. Entering test cases manually remains available as the alternative if you prefer to write your own.